**Interview practice: explaining `strict: true` on the Claude API**

*What does the setting do?*
It turns on strict tool use, the part of structured outputs that holds a tool call's input to the tool's JSON schema. It uses the same grammar pipeline as JSON outputs, which apply a schema to the response itself.

*Why not mark all thirty of an agent's tools as strict?*
Such a request may hit the complexity limits or return `Schema is too complex for compilation.` The first remedy is selective use. A tool that books a shipment, where malformed input causes real problems, stays strict. A simple lookup tool can rely on the natural adherence of a model such as `claude-opus-5-6`.

*Once a tool is strict, is its input always safe to parse?*
No. The deciding signal is `stop_reason`. A strict tool's input should be parsed, and the tool run, only when the value is `tool_use`. For JSON output the corresponding value is `end_turn`. Under anything else, `max_tokens` and `refusal` included, the output might not match the schema.

*What is kept after the request under zero data retention?*
The prompts and Claude's outputs are not stored. Only the JSON schema is cached, for up to 24 hours since it was last used, and this applies to strict tools as it does to JSON outputs. A complete answer adds two qualifiers: the feature's eligibility is qualified, and restrictions apply to Covered Models.